"You see the future before other people do," Boris Cherny told Spotify's Niklas Gustavsson on Office Hours, before asking what in the culture or the people produced that. As evidence, the creator of Claude Code pointed to a progression that began with early model experiments. The two later steps he named were Spotify's building of Honk and its building of background agents on the Claude Agent SDK.